Publishing to the public anthropics/claude-code-playground repository is a manual job done by a maintainer. The maintainer exports from a clean checkout of the private `main` branch, reviews the full diff, and then commits and pushes by hand. Internal instructions guide the process, and they are kept in the private repository, which is also where Anthropic staff add new entries.